**`anthropic-beta` and the Files and Skills APIs**

`anthropic-beta` is the request header that Claude Managed Agents endpoints require, but it has no required role on two neighboring APIs. The Files API at `/v1/files` and the Skills API at `/v1/skills` are out of beta and need no beta header. They still need what every endpoint needs: an `anthropic-version` header (for example `2026-10-21`) and an API key, sent in `x-api-key` or as `Authorization: Bearer <key>`.